Grunt work in Claude Code can be run with thinking turned off for a single session, though not on Fable 5. This matters for cost because many of the output tokens a session produces are thinking tokens. The usual control over thinking per turn is the effort level chosen with `/effort`, and switching thinking off sits one step below `/effort low`. Lydia Hallie's article of August 14, 2026 gives the launch command for it:

```
MAX_THINKING_TOKENS=0 claude
```